**Someone on my team said the Agent SDK Dev plugin has been installed more than 60,000 times. Is that accurate?**

Yes. The Claude marketplace listing for Agent SDK Dev showed 66,631 installs, which is above the figure your colleague gave. That number is the count the listing displayed at one point in time, so treat it as a snapshot. Agent SDK Dev is the Claude Agent SDK Development Plugin, a development kit for building Claude Agent SDK applications in TypeScript and Python. It offers the `/new-sdk-app` command for creating projects and verification agents for checking them against best practices.